**Are nulls and empty values normal in a Managed Agents deployment?**

*So I was reading through the sample deployment object and half of it looks blank. Does that mean the thing didn't get set up properly?*

Those values are what a live deployment can look like. Anthropic's example 200 response for Create Deployment (`POST /v1/deployments`, Managed Agents beta of the Claude API) includes:

```json
{
  "status": "active",
  "paused_reason": null,
  "archived_at": null,
  "async_tools": {"type": "disabled"},
  "metadata": {},
  "resources": []
}
```

The deployment is active, has no pause reason, and isn't archived; async tools are disabled, and no metadata or resources are attached. Read `status` together with `archived_at`, since archived deployments also report `active`. A null `archived_at` is what marks this one as not archived.